Querying human genomics data alongside longitudinal clinical data from inside Claude is the purpose of one plugin in the Claude marketplace. The data comes from a research dataset that pairs exome-sequenced participants with linked electronic health record (EHR) data, and users put their queries to it directly in Claude. Both the dataset and the plugin carry the same name: the dataset is Helix GenoSphere™, and the marketplace plugin is listed as Helix GenoSphere.